Server logs for a podcast show-notes generator on the Claude API suggest that one change would save several seconds per episode. The developer worked this out without spending anything and wants to ship it.

Sizing the change that way was right. In a measured latency search, where many speed changes are weighed on a quality eval, each single change is measured by the cheapest route that can see it, such as timing one request or reading the logs. Those routes have a blind spot: they show seconds only and say nothing about whether the show notes are still good. The change therefore still meets the eval once. That happens either in a combination (a set of changes switched on together) or in the later stage where each kept change is removed once. Changes sized from logs aren't crossed into combinations, so this one meets the eval in the removal passes.